**Q: Someone in the hallway mentioned that the Claude desktop app can run against our own Bedrock, so what we type and what comes back stay in our AWS environment. Did I hear that correctly?**

Yes. The option is called Claude Desktop on Amazon Bedrock. Anthropic's webinar "Enterprise Transformation with Claude on AWS: Paths to Production" describes it as the Claude desktop app pointed at a customer's own Bedrock, with the result that prompts and outputs stay inside that customer's AWS boundary.

The webinar treats it as a separate path from Claude on Amazon Bedrock, despite the similar name. Claude on Amazon Bedrock is presented as something to build on, while Claude Desktop on Amazon Bedrock is the desktop app that you deploy.